Unlinking is an action reserved for Anthropic. An organization that has set up a linked cloud account for Claude (an AWS account, Google Cloud project, or Azure subscription that it proved it administers) can't remove the link itself. Nor can it move the account to another organization, because only Anthropic can do that too. An account can be linked to one organization at a time.